The `--setting-sources` flag of Claude Code affects the warning dialog for `bypassPermissions` mode, the dialog asking you to accept responsibility for actions taken without permission checks. If you pass the flag without `user` in its list, the dialog can appear again although you accepted it earlier. To skip it, add `user`, as in `--setting-sources user,project`.